An online-payments startup audits its Claude keys, service accounts, and rate limits with hand-written HTTP calls, because its engineers avoided SDK methods labeled beta. The wrappers have become a chore to maintain.

The Admin API, which manages the organization itself, got non-beta SDK and CLI methods on September 30, 2026. They live under `client.organization` in the SDKs and `ant organization` in the `ant` CLI. The move covered organization info, members, invites, workspaces, API keys, rate limits, service accounts, workload identity federation, customer-managed encryption keys, and compliance settings.

The startup can upgrade to one of that day's releases, such as Python SDK 1.10.0 or `ant` CLI 1.37.0, and replace its wrappers with those methods. The same releases kept `client.beta.organization` and `ant beta:organization`, so any teammate's script already using the beta paths did not have to change at once.